**My scheduled Claude Managed Agents runs need a GitHub repo and stored credentials. Can a deployment carry those, or is that only for sessions I create myself?**

A deployment can carry them. In the Managed Agents beta, a deployment fires sessions on a schedule, and CreateDeployment supports optional session configuration the same way CreateSession does. That includes `resources`, `vault_ids` (vaults hold credentials for MCP auth and environment variables) and `budget`. Add fields like these to the deployment body:

```json
"resources": [
  {
    "type": "github_repository",
    "url": "https://github.com/owner/repo",
    "authorization_token": "ghp_..."
  }
],
"vault_ids": ["vlt_abc123"],
"budget": {
  "type": "limit",
  "max_list_cost": { "amount": "2500", "currency": "USD" }
}
```

The budget amount is in cents, so `"2500"` means $25.00.